# Worked example: three configuration changes with the Anthropic Python SDK (beta)

An administrator has three edits to make through the beta `client.beta.organization` namespace of the Anthropic Python SDK. Each follows a read-then-update pattern, and each `update` is a POST. Below, `client` is an SDK client and the `*_params` dictionaries hold request parameters.

**A workspace rate limit.** The limits of a workspace come from GET /v1/organizations/workspaces/{workspace_id}/rate_limits as `SyncPageCursor[BetaWorkspaceRateLimit]`. The update adds /{rate_limit_id} to that path and returns `BetaWorkspaceRateLimit`.

```python
org = client.beta.organization
limits = org.workspaces.rate_limits.list(workspace_id)
limit = org.workspaces.rate_limits.update(
    rate_limit_id, workspace_id=workspace_id, **limit_params
)
```

**A service account's membership in that workspace.** The administrator starts from the service account but finds that `service_accounts.workspaces` offers only `list`, `add` and `remove`. The workspace side, `workspaces.service_accounts`, shares the type `BetaServiceAccountWorkspaceMember` and is the only side with `retrieve` and `update`. Both act on /v1/organizations/workspaces/{workspace_id}/service_accounts/{service_account_id}.

```python
accounts = org.workspaces.service_accounts
member = accounts.retrieve(service_account_id, workspace_id=workspace_id)
member = accounts.update(
    service_account_id, workspace_id=workspace_id, **member_params
)
```

That resource also has `remove` on the same path, with the same two IDs, returning `ServiceAccountRemoveResponse`. On /v1/organizations/workspaces/{workspace_id}/service_accounts it has `list(workspace_id, **params)` (GET, returning `SyncPageCursor[BetaServiceAccountWorkspaceMember]`) and `add(workspace_id, **params)` (POST, returning one member).

**A Google project's data controls.** A single identifier, `project_number`, is enough. GET and POST share /v1/organizations/providers/google/projects/{project_number}/data_controls, and both calls return `BetaGoogleManagedProjectDataControls`.

```python
controls = org.providers.google.projects.data_controls
before = controls.retrieve(project_number)
after = controls.update(project_number, **control_params)
```